**Showing a custom line above Claude Desktop's message box**

To put a single line of an organization's own text over the message box in Chat, Cowork and Code, an administrator supplies a program that prints it, and Claude Desktop runs that program. Windows requires the program to sit in Program Files on the system drive, while macOS and Linux require that only root can write to the program and to each folder above it. The third-party (3P) setting for this is `sessionStatusLine`, new in v4.4212.0 on 2026-10-29.